Helping customers tell which translations need review from those ready for immediate publication was the purpose of a planned quality evaluation, to be carried out by Claude through the Multidimensional Quality Metrics (MQM) framework. A related plan called for retrieval augmented generation (RAG) to match translations to each customer's style and context. Both were future steps that the localization platform Lokalise described in its claude.com case study.